**In Microsoft Foundry, what goes in the model field for Claude Opus 5.6, and does it run on Azure like my Claude Opus 4.8 deployment?**

Send the name of your deployment. Create a Claude Opus 5.6 deployment in Microsoft Foundry, then pass that deployment's name as the model ID.

It does not run on Azure. In Foundry, Claude Opus 5.6 is hosted only on Anthropic, so leaving an Azure-hosted Claude Opus 4.8 deployment changes where your prompts are processed. The same holds for Azure-hosted deployments of Claude Opus 5.5, Claude Opus 5, Claude Sonnet 5, Claude Sonnet 5.5 and Claude Sonnet 5.6.